**Animation priorities set by `<frontend_aesthetics>`**

`<frontend_aesthetics>` is Anthropic's sample frontend design system prompt, given with its advice on Claude Opus 4.5 and Claude Opus 4.6. It asks Claude to animate both effects and micro-interactions. The tool depends on the target: HTML gets CSS-only solutions first, and React gets the Motion library when that library is available. The prompt also ranks outcomes, stating that one well-orchestrated page load with reveals staggered through `animation-delay` delights more than scattered micro-interactions do.